**Moving a domain's Claude sign-in takes effect on save**

The moment an admin saves a new identity provider for a domain, every user on that domain signs in to Claude the new way. The change is made on the **Domains** page of a parent organization: verify the domain if that hasn't been done, use the pencil icon under **SSO sign-in at**, clear any identity provider the domain currently uses, pick the new one, and finish with "Save". Routing domains among several identity providers is a beta capability of centralized management, offered on Enterprise plans and Claude Platform.